SEP-2567 (created 2026-03-11) and SEP-2549 are complementary Model Context Protocol (MCP) proposals on list caching. SEP-2567 removes the session as a source of variation in `tools/list`, `resources/list` and `prompts/list`, so clients have a stable thing to cache. SEP-2549 defines a server-advertised TTL (time to live) on list responses and the interaction with `notifications/*/list_changed`, which together specify how long to keep a cached list and when to invalidate it.